A junior accountant has been asked to bring the recorded value of the company's tokens in line with the market on the last day of the year. One of the tokens is now worth less than the company paid, and he isn't sure whether that is the same kind of entry. The tres-cost-basis skill, part of the TRES Finance plugin for Claude Code, defines both terms. A reevaluation adjusts the fair market value (FMV) of inventory lots at a specific point in time. An impairment is a special case of reevaluation in which the FMV drops below cost. Both are created with the `createReevaluation` mutation, where the `isImpairment` field separates them: `false` is a standard mark-to-market reevaluation and `true` is an impairment write-down. The skill tells Claude to always confirm with the user before creating one.